**What is the Agent SDK Dev plugin, and which languages does it work with?**

Agent SDK Dev, also called the Claude Agent SDK Development Plugin, is listed on the Claude plugin marketplace as a development kit for building applications with the Claude Agent SDK. It supports two languages, TypeScript and Python. According to the listing, its scope is the whole lifecycle of Agent SDK development. That begins with initial project scaffolding, meaning the generation of a starting project, and runs through to verifying the application against best practices. The plugin handles the first stage with an interactive command, `/new-sdk-app`, and the last with verification agents that review the application.